A florist chain's ordering assistant will open to customers at nine on Monday. The deploy script points the new Claude workspace at the chain's Amazon S3 bucket and routes customers to it on the very next line.

Those two lines need a gap between them. Customer-owned storage in Enterprise Frontier Safeguards (EFS, in beta) keeps a workspace's Sealed Safety Data in your bucket, but the change doesn't take effect right away. This holds for selecting the bucket in the Claude Console and for attaching it through the Admin API. Until an attach takes effect, Sealed Safety Data from a workspace that had no safety data bucket might go to Anthropic-managed storage.

The developer should select or attach the bucket before the workspace carries any traffic that needs to be stored there, and confirm that the change has taken effect before opening the assistant.